Claude Code quotas at enterprise scale were a problem for Syracuse University, according to Chief Digital Officer Jeff Rubin, because there was no way to set individual spending limits. His team told Anthropic that it needed help. Rubin said the university was in a beta program within a week and implemented it immediately, and he offered the episode as the difference between being viewed as a partner and being viewed as a customer.